**My guess is that DNS access in the MuuMuu Domain plugin is read-only, so I can list records but not touch them. Correct?**

That guess is mistaken. The MuuMuu Domain plugin from GMO Pepabo, which connects to the Muumuu Domain registration service, can list, create, update and delete DNS records, the entries that tell the internet where a domain's names point. Five tools cover this work. Two of them list records: `list-me-dns-records` and `list-me-dns-records-by-fqdn`, where FQDN stands for fully qualified domain name. The other three make changes: `create-me-dns-record` adds a record, `update-me-dns-record` modifies one, and `delete-me-dns-record` removes one.